An event planner has written four paragraphs trying to explain the look she wants for a gala flyer: airy but not empty, elegant but not stiff. Reading it back, she finds that it still misses the feel of the invitation she designed last spring.

With Claude she can skip the long description and use reference files. She uploads her brand styling documents along with screenshots of the designs she wants to echo, and writes "match this visual approach." Claude reads the images and interprets the aesthetic: typography style, color relationships, spacing rhythm and overall mood. Visual examples capture subtle qualities that are difficult to articulate in text, which was exactly her problem. Her prompt can then concentrate on the practical details, such as the flyer's dimensions and the information it must carry.